**We reach Claude through a cloud provider. Do the standard steps for offering Enterprise Frontier Safeguards to customers work for us?**

The main setup steps for Enterprise Frontier Safeguards (EFS) on customer traffic, a beta, are written for Claude Platform. Elsewhere the route depends on where you run:

- Amazon Bedrock has its own steps, "Offer Enterprise Frontier Safeguards on Amazon Bedrock."
- Claude Models on Google Cloud (Google managed) uses the "Google Cloud setup steps for platforms."
- Claude Models on Google Cloud (Anthropic managed) and Claude Platform on AWS both follow "Setup on other platforms."

For any other platform where you can offer EFS, contact your cloud provider's account team. Check which Google Cloud variant you use, since the two follow different steps.